The Mapbox connector's Claude marketplace listing covers route planning under the heading "Route plans that hold up." It lists three things that users can do with the connector in Claude: compare real drive times, plan trips with multiple stops, and see how far they can get in a chosen number of minutes from any starting point.